How much of the internet Claude's code can reach in a Team or Enterprise organization is the owner's decision, and there are four levels. Network egress can be toggled off, limited to package managers, extended to package managers plus specific domains whitelisted one at a time, or opened to All domains. These choices govern code execution and file creation and are made under Allow network egress in Organization settings > Capabilities.